A plugin installed from the community marketplace, next-steps among them, may stop loading, and the remedy given is to install it again from claude.ai/plugins, which is also where users are now told to look for plugins. The reason is the status of the GitHub repository behind that marketplace, anthropics/claude-plugins-community. According to its README, the repository is deprecated, with archiving to come first and deletion afterwards.